The `speed` parameter and the matching `usage.speed` field were added to Messages in version 1.15.0 of the Anthropic Python SDK, released on 2026-10-15. In that same version, `between_tools` joined the thinking types listed in model capabilities. All three additions shipped in the 1.x line, before the major-version change to 2.0.0 on 2026-10-21.